Matching inputs to outputs by position is unsafe with Claude API Message Batches, because the order of the results need not follow the order of the requests. Ruby code that zips the two lists together can attach a summary to the wrong article. Look up the original record through the identifier carried on each entry, `custom_id`.

```ruby
# titles maps each custom_id to an article title
client.messages.batches.results_streaming(batch.id).each do |entry|
  puts "#{titles[entry.custom_id]}: #{entry.result.type}"
end
```